**I keep pasting the same system prompt and tool list around. Can Claude Managed Agents save that setup, and is there a UI for it?**

Yes to both. What you want is an agent configuration. In Claude Managed Agents, it is a reusable, versioned definition of what a session runs, and it covers five things: the model, the system prompt, the tools, the MCP servers and the skills. Because the configuration is reusable, many sessions can run the same setup.

For the UI, open the Console agent builder. It is a visual interface in the Claude Console where you can create an agent, configure it and test it.